"No silent supplement" is a rule in the `termination-review` skill of Anthropic's employment-legal plugin. It applies when the configured legal research tool returns few or no results for a jurisdiction's final-pay, PTO, notice or WARN rule. Claude is told to report what was found and stop, without filling the gap from web search or model knowledge unasked. It then offers four options: broaden the query, try a different research tool, search the web with results tagged `[web search — verify]`, or stop and flag for attorney verification. The rule's stated reason is that a lawyer decides whether to accept lower-confidence sources.